`target_info` is the metric to check for Claude Code's host attributes when you use the `prometheus` exporter: `host.name` and `host.id`, enabled by `OTEL_RESOURCE_INCLUDE_HOST=1` on v2.1.326 or later, appear there as the labels `host_name` and `host_id`. With another metrics backend that doesn't surface OpenTelemetry resource attributes, look in the resource block of events and traces. You can also declare the host name yourself in `OTEL_RESOURCE_ATTRIBUTES`, which by default reaches metric datapoints as well.